An architecture studio's software has a "premium" toggle that pushes every Claude request to the highest setting. Users complain about waiting, costs are up, and nobody can point to better results.

The toggle sends `max` effort, the level with no constraint on token spending beyond the output limit, and it often doesn't pay off. On Claude Fable 5.2 and Claude Mythos 5.2, `max` runs slower and costs more than `xhigh`, frequently for only a small gain. On those models it belongs to two cases: measuring the model's ceiling, and the rare task where time and tokens don't matter.

The studio's Claude Sonnet 5.6 features need similar restraint, since `max` there can use many more tokens for no gain. When `medium` falls short on Claude Sonnet 5.6, `high` and `xhigh` come before `max`.